An essay-feedback tool for language learners reads the same field from every fragment Claude sends, and the reasoning column never gets any content. The TypeScript handler assumes that all fragments share one shape.

They differ. In a Claude API stream, pieces of content arrive as `content_block_delta` events, and `event.delta.type` says which kind each one is. A `"thinking_delta"` holds reasoning in `event.delta.thinking`, while a `"text_delta"` holds reply text in `event.delta.text`. The handler should branch before reading.

```typescript
let reasoning = "";
let feedback = "";

for await (const event of stream) {
  if (event.type === "content_block_delta") {
    switch (event.delta.type) {
      case "thinking_delta":
        reasoning += event.delta.thinking;
        break;
      case "text_delta":
        feedback += event.delta.text;
        break;
    }
  }
}
```

The `stream` comes from `client.messages.stream(...)`. On Opus 4.7 and later or Sonnet 5 and later, it needs `thinking: { type: "adaptive", display: "summarized" }` for the thinking text to be non-empty.